The head of legal operations at a retailer notices that three lawyers on her team push back on different clauses in the same kind of vendor agreement, and she wants one standard applied every time. Spellbook's Playbooks feature turns a team's review practice into enforced policy. The in-house team codifies how it reviews master service agreements and NDAs (non-disclosure agreements), including what it negotiates and what it concedes. Spellbook's Claude-powered agents then apply that standard to every contract that follows. Anthropic's case study says this lets each legal team's own review standards be applied automatically at a volume of thousands of contracts a year, which is the load in-house teams see.